Developers who want Zoom meetings inside their own web application need guidance on the Zoom Meeting SDK for Web, and on SharedArrayBuffer setup if they expect HD video, gallery view or virtual backgrounds. The anthropics/knowledge-work-plugins repository on GitHub provides that guidance through its partner-built Zoom plugin for Claude. The relevant skill lives at `partner-built/zoom-plugin/skills/meeting-sdk/web/SKILL.md` and is named `zoom-meeting-sdk-web`.